**I manage a sales team, and every week I'm asked how our work relates to pipeline. My understanding is that the Common Room connector for Claude covers reporting too, not just looking up contacts. Is that so?**

It is. Reporting is one of the capabilities in Common Room's Claude marketplace listing, which puts it this way: "Report on your team's activity and tie it to pipeline." The connector can therefore do two linked jobs for a manager. It can report what the team has been doing, and it can connect that activity to pipeline. This comes in addition to the connector's account and contact research, its prospect lists and its actions on contacts.